Daniel is a platform engineer at a brokerage. He has a rough prototype of an automated assistant running on his laptop, and two questions remain: how to build it properly for financial work, and how to run it for real users.

Both are listed learning goals of "Claude Code for Financial Services", Anthropic's on-demand webinar on claude.com. The first is how to build agents for FSI (financial services) workflows using Claude Code and the Agent SDK. The second is best practices for deploying three kinds of agents in production: SWE (software engineering), compliance, and claims agents. The session, which features Boris Cherny, Head of Claude Code at Anthropic, is described as hands-on and is aimed at technical teams looking to deepen their Claude Code deployments. Daniel can watch it at https://claude.com/resources/webinars/claude-code-for-financial-services-boris-cherny with his two questions in hand.